**A stop sequence is left out of the output**

A stop sequence, a string that ends Claude's generation, does not appear in the returned text. The Claude Academy course on Claude with Google Cloud's Vertex AI demonstrates this in Python with its helpers `add_user_message` (adds a user message) and `chat` (sends the messages to Claude):

```python
add_user_message(messages, "Count from 1 to 10")
answer = chat(messages, stop_sequences=["5"])
```

The result is `"1, 2, 3, 4, "`. Output ends right before the "5", and the comma and space that preceded it remain.